Claude's citation capabilities are crucial for the regulatory documentation that Bluenote produces for life sciences clients, according to Anthropic's case study. Bluenote CTO Katsuya Noguchi explained why: "For medical and technical documentation, tracing content back to source data at a granular level is critical for quality control and audits." He added that Claude allows Bluenote to deliver high-quality, reliable outputs that can be traced back to sources for its clients.